**Q: I'm an engineer reading a chart from the ip-legal fto-triage skill. Our product matches most of a claim's elements, so that's literal infringement, right?**

Not under the US all-elements rule, as this freedom-to-operate triage skill in Anthropic's claude-for-legal repository states it. A claim is infringed only if the accused product practices every element of at least one claim, so missing one element literally means no literal infringement on that claim. For that reason the skill says "Every element matters" and tells Claude not to skip any. A gap doesn't clear your product, though. The skill separately flags whether the doctrine of equivalents might reach a missing element, it never concludes "no infringement," and it requires attorney review when elements are not clearly present.